Priya added her invoicing server to Claude by pasting its URL, then asked Claude to send it a receipt. No file arrived. She asked for a report, and the file was missing from the tool's result. Her server logs showed no error at all.

That silence is what happens when a connector isn't linked to a Connectors Directory listing. File transfers for Claude connectors, which move files between Claude and a tool through the experimental `io.modelcontextprotocol/files` extension, work for connectors that people add from the Connectors Directory. Adding a server by URL doesn't link the connector to its listing. For an unlinked connector, Claude sends no files, removes any files from its tools' results, and gives the server no error.

Priya should add the connector from the Connectors Directory and confirm that the address she connects to exactly matches an address on her listing.